**The `user.message` event**

`user.message` is the event type for a user message in a Managed Agents session conversation. In the example from the beta Stream Events endpoint, which streams a session's events, it has four fields:

- `id`: an identifier that begins with `sevt_`
- `type`: the string `"user.message"`
- `content`: an array of blocks such as `{"type": "text", "text": "..."}`
- `processed_at`: a timestamp, for instance `2026-03-15T10:00:00Z`